A request hook, the `request` executable that Claude Code's self-hosted Agent Proxy runs to block or answer requests, must be read before its first run, and test runs count. Read the whole installed `request` file, or the ConfigMap's `request` data in Kubernetes, along with any file the hook runs. Check it against the rules for a request hook, such as failing closed and parsing the request as the proxy forwards it, and then test it.